# Comparing transcript coverage in Anthropic's Compliance API

Anthropic's Compliance API has session endpoints that return transcripts of sessions in several Claude products. The products are not all at the same release stage, so the status of a transcript depends on the product in which the session took place.

| Session type | Returned by | Release stage |
|---|---|---|
| Cowork | Session endpoints | Generally available |
| Claude Code | Session endpoints | Generally available |
| Claude Science | Local session endpoints | Beta for Enterprise organizations |
| Claude for Microsoft 365 (Excel, PowerPoint, Word, and Outlook) | Local session endpoints | Beta for Enterprise organizations |

## The generally available group

Cowork and Claude Code sessions are the two types that moved out of beta. Anthropic's claude.com changelog, which lists the change for Enterprise accounts and for Security and Legal departments, says the move lets audit and governance teams treat the endpoints as a stable part of their process and build on them.

## The beta group

Claude Science sessions are covered in beta, as are Claude for Microsoft 365 sessions in four applications: Outlook, Word, PowerPoint, and Excel. An Enterprise organization gets these transcripts from the local session endpoints. A transcript of a Claude for Microsoft 365 session in Word, for example, falls under beta coverage, while a Claude Code transcript falls under general availability.

## Credentials

Anthropic's instruction for access reads: "Use your existing Compliance Access Key and the read:compliance_user_data scope." Retrieving session transcripts therefore relies on the key that the organization already holds, together with the `read:compliance_user_data` scope.